**How big is the Zoom Users API? Rough count is fine.**

An exact count is available. According to the Users API reference in the Zoom plugin (partner-built folder of Anthropic's knowledge-work-plugins repository), the Zoom Users API has 71 endpoint operations spread over 41 path templates. An operation is one HTTP method on one path, which is why operations outnumber paths. The reference sorts them into 4 tags, or groupings:

- Contact Groups: 8 operations
- Divisions: 7 operations
- Groups: 21 operations
- Users: 35 operations

Users is the largest tag, with nearly half of the total, and Divisions is the smallest.